**We use Claude Platform on AWS. I was going to fetch our external key config from api.anthropic.com with a Bearer token. Is it the same call?**

The path is the same, but the host and authentication change. On Claude Platform on AWS, a CMEK external key config is retrieved from the regional host `aws-external-anthropic.$AWS_REGION.api.aws`, and the request is signed with SigV4 using your AWS credentials:

```bash
curl https://aws-external-anthropic.$AWS_REGION.api.aws/v1/organizations/external_keys/$EXTERNAL_KEY_ID \
    -H 'anthropic-version: 2026-10-21' \
    --aws-sigv4 "aws:amz:$AWS_REGION:aws-external-anthropic" \
    --user "$AWS_ACCESS_KEY_ID:$AWS_SECRET_ACCESS_KEY" \
    -H "x-amz-security-token: $AWS_SESSION_TOKEN" \
    -H "anthropic-workspace-id: $ANTHROPIC_AWS_WORKSPACE_ID"
```

The region appears twice, in the URL and in the `--aws-sigv4` value. Your access key pair goes to `--user`, the session token to `x-amz-security-token`, and the workspace ID to `anthropic-workspace-id`.